**What's the overhead per skill in Claude Managed Agents? Deciding whether to be generous or strict about what each agent gets.**

Lean toward strict, because attached skills cost you in two places. The first is context: every skill you add brings instructions and metadata that help the model use it, and those take up a modest share of the session's context window. The second is startup time: the more skills are mounted, the longer the session's sandbox takes to start.

In practice, match skills to each agent's task. An agent that builds slide decks gets `pptx`, an agent that works on spreadsheets gets `xlsx`, and neither carries the other's skill unless its job calls for both. Skills in Claude Managed Agents are currently in beta.